**People keep saying "adaptive" and "extended" thinking like they're synonyms. Which does Claude Opus 4.7 have, and what happens if I never touch the effort setting?**

They are different modes, and Claude Opus 4.7 uses adaptive thinking. With adaptive thinking the model decides for itself how much to think, and you steer that decision through the effort parameter. Extended thinking refers to the manual mode on earlier models, which is controlled with `budget_tokens`.

If you leave effort unset on the Claude API, Claude Opus 4.7 uses its default of `high`. Defaults vary between models: Claude Opus 5.6, the current Opus model, defaults to `medium`, so a request with no effort value runs at a different level after a migration.